A museum curator receives a draft exhibition catalogue in Word. The designer has left margin notes and placed several photographs in it, and the curator wants those notes and pictures examined, not just the running text.

According to the docx skill in Anthropic's claude-agent-sdk-demos repository, some parts of a Word document call for raw XML access, meaning reading the XML files stored inside the `.docx` archive. These are comments, complex formatting, document structure, embedded media and metadata. The designer's notes are comments and the photographs are embedded media, so both are on that list. For any of these features, the skill tells Claude to unpack the document first and then read its raw XML contents:

```bash
python ooxml/scripts/unpack.py <office_file> <output_directory>
```

Here `<office_file>` is the catalogue and `<output_directory>` is the folder that receives the unpacked contents.